Elena builds a writing assistant for a newsroom. When a reporter refers to a background brief by name, she wants that brief's text placed in the prompt straight away. Today reporters copy and paste it themselves, and her first alternative was an elaborate tool-based exchange.

Resources in a Model Context Protocol (MCP) server are the better match. Their key advantage is that the client can proactively fetch data without relying on tools or complex interactions. That suits document mentions, where content is injected into prompts automatically based on what the user references.

In Elena's app, the client spots the mention and sends a ReadResourceRequest with the brief's URI, following a template like `docs://documents/{doc_id}`. The server responds with the text, and the client adds it to the prompt.